No trades placed, no funds touched and no wallet keys requested: these are three commitments made in a Claude marketplace listing for a Hyperliquid data plugin. The plugin, Coinversa Pulse, has more than 100 tools, every one of which only reads data. By the listing's own statement, what it supplies is market data and analytics, and it should not be treated as investment advice.